**I'm polling my Claude Managed Agents session for a status like "error" or "failed" and never see one. How do I detect errors?**

No such status exists. A session has only four status values: `rescheduling`, `running`, `idle` and `terminated`. Errors surface in the session's event stream as `session.error` events, so read the stream and watch for that event type.

Status can reflect the aftermath of an error, but it is an incomplete signal. A session shows `rescheduling` after a retryable error, and an unrecoverable error leads to `terminated`. However, `terminated` is also the status of a session that ended on completion, and you have to fetch the session to learn which of the two happened.